**Q: Do messages with Claude in Slack sit outside our workspace's retention settings?**

No. Your workspace's Slack retention policies apply to the messages in Slack, including when people converse with Claude there. Whatever retention your workspace has set covers those messages.

Two related rules govern the same conversations. They are kept apart from claude.ai, so a conversation started in Slack doesn't show up in claude.ai chat history. And if you disconnect, your Slack conversations with Claude are deleted within 30 days.